`read_only` can be `true` even for a Claude Tag Bundle credential of a type that the Claude Tag API adds, such as `oauth2_jwt_bearer`. One cause is a setting that the API doesn't have. Examples are extra JSON Web Token (JWT) claims, another port, and a limit on HTTP methods. With any such setting, the API, which is in beta for Claude Enterprise organizations only, can read the credential, but it answers an update or delete with `400` and `credential_read_only`. Changes go through claude.ai.